On a hosting service, requests reach an MCP server over the network, so switching the transport to Streamable HTTP is not enough. A server built with the MCP Python SDK also has to open itself to the network and list its public hostname. The first is done with `host="0.0.0.0"`, and the second with `allowed_hosts` in a `TransportSecuritySettings` object:

```python
from mcp.server.transport_security import TransportSecuritySettings

security = TransportSecuritySettings(
    allowed_hosts=["rooms.example.com", "rooms.example.com:*"],
)

if __name__ == "__main__":
    mcp.run(
        transport="streamable-http",
        host="0.0.0.0",
        transport_security=security,
    )
```